Stop reason, then terminal reason, then subtype: that is the order for telling failed runs apart in the Python Agent SDK (`claude-agent-sdk`). Starting with the subtype misleads, since declined responses usually report `"success"` there and failed final requests do too. The three values are `data["stop_reason"]`, `terminal_reason` and `subtype` on a `ResultError`, the exception (0.2.140 or later) for runs that end with an error result.

```python
def failure_signals(e: ResultError):
    first = e.data.get("stop_reason")
    second = e.terminal_reason
    third = e.subtype
    return first, second, third
```